**Q: I had a bunch of things installed in Claude before the tabs got merged. I'm guessing they carried over and I don't have to install them all again?**

That guess is correct, according to the Claude changelog. When Anthropic replaced the separate Skills, Connectors, and Plugins tabs with one Plugins page, existing installs were kept. The changelog puts it this way: "What you've already installed stays installed." The place where you find these items changed, since plugins, skills, and connectors moved to the single Plugins page and Customize in the sidebar became Plugins. Anything you had installed in Claude before the move remained installed after it, so the change doesn't call for reinstalling.